Harbor staff approve berth reassignments that an agent proposes. The developer counts failures by reading only the reason given when the session comes to rest, and one week the total is lower than the number of errors seen in the stream.

In Claude Managed Agents (beta) with async tools, a stop can be hidden behind a pending approval. If a call waits on you when the thread goes idle, the event has `requires_action`. At any stop other than the budget, no later idle event has the stop's own reason, so `retries_exhausted` never shows up for it. The budget differs, because `budget_reached` follows once no script is open.

Counting `session.error` events catches the errors that this tally missed. In the hidden case a subagent's thread doesn't terminate, and the agent can continue after your answer or message.